# Questions before adopting Claude for Foundation Models

**Does existing `LanguageModelSession` code carry over?**
The session API is the same. Claude for Foundation Models, the Swift package `ClaudeForFoundationModels`, makes Claude a server-side model that conforms to the `LanguageModel` protocol in Apple's Foundation Models framework. Tool calling, guided generation, streaming and `respond(to:)` go through the session just as they do for Apple's on-device model. The package is in beta for the OS 27 betas, and its APIs may change before general availability.

**How is it added to a project?**
In Xcode, open **File ▸ Add Package Dependencies…** and enter the repository URL, or declare it in `Package.swift`:

```swift
dependencies: [
  .package(url: "https://github.com/anthropics/ClaudeForFoundationModels.git", from: "0.1.0")
]
```

The target then needs `ClaudeForFoundationModels` in its dependencies, and source files write `import ClaudeForFoundationModels` next to `import FoundationModels`.

**Can I see it running before writing code?**
On a macOS 27 host, yes. `Examples/ClaudeExample` in the repository is a command-line target that streams one chat turn to the terminal through `LanguageModelSession`, followed by token usage. Adding `--search` enables server-side web search for the turn.

```sh
ANTHROPIC_API_KEY=<key> swift run ClaudeExample "What should I see in Kyoto?"
```

**Will the model behind `claude-opus-5-5` be swapped out because the ID has no date?**
No. From the 4.6 generation onward, dateless IDs identify pinned snapshots. They are not evergreen pointers, and the model behind the ID stays the same.

**How does the package know which request fields a model can take?**
Each `ClaudeModel`, the type that identifies a model, declares its capabilities: image input, structured output, adaptive thinking, effort levels and sampling parameters. The bridge consults that declaration when deciding which fields to send, because a field that the model rejects causes a hard error.